### How many messages survive, and when not to trim

*In Anthropic's keep-recent-turns example for threshold compaction, what exactly gets kept? Our agent has long-running async tools, if that changes anything.*

Three messages are kept: the previous exchange plus the current user message. They go right after `{"role": "assistant", "content": [compaction_block]}`, with thinking blocks removed from the assistant turn.

Async tools do change it. Before replacing your list at each compaction (beta, `compact-2026-01-12`), check two things. Was a tool call still running at the block, meaning that its latest `tool_result` before the block has `status: "running"`? Does one of the three messages hold a `tool_result` for a call made before them? If either is true, the calls need the original messages. Keep your full list, append the response and continue the request.